**Comparison: two routes to capturing a task in the `build-agent` skill**

Anthropic's Small Business plugin has a skill named `build-agent`, and its guide "Capturing the Task" gives Claude two ways to learn a business owner's task. Which one applies depends on whether the owner has just walked through the task in the conversation.

| | Task was just walked through | Task was not walked through |
|---|---|---|
| Starting material | The transcript, treated as the specification | The last specific time the owner did the task |
| Claude's main activity | Extracting, without starting over with questions | Asking, following the actual sequence |
| What it looks for | Sequence, sources, decisions and corrections | Answers to a short set of questions |

On the first route, Claude notes what happened in order, every file, system or place data came from, every point where a judgment was made, and everywhere the owner said "no, actually". It then confirms the shape in a single pass: one block containing the numbered steps and the rules it picked up, ending in one question such as "Right?".

On the second route, the guide names five questions that produce the most useful answers: "What did you open first?", "Where did that number come from?", "What would make you stop and think here?", "What went wrong the last time this went badly?" and "What would you never want this to do on its own?".

Questioning is capped at three to five questions before a draft is shown. The guide supplies wording for the handoff:

```
That's enough to build a first version. Let me draft it and you tell me what's
wrong — faster than me guessing at more questions.
```